An engineer at a brewery runs an inventory-reconciling agent from the command line on a back-office server. She worries about pressing Ctrl+C while the agent is halfway through running a script, and she wonders whether she needs a wrapper to catch the interruption.

No wrapper is needed if her self-hosted worker for Claude Managed Agents (beta) is the `ant` CLI. The CLI handles SIGINT and SIGTERM on its own. On either signal, it cancels the tool call in flight, posts that call's error result, and marks the work item (the queued unit of work that the worker claimed for the session) as `stopped`.

The shutdown still takes time, so she should let it finish before any hard kill, since a killed process runs no teardown. The built-in handling belongs to the CLI only: the SDK's `EnvironmentWorker` installs no signal handlers.